Adjusting a Legal Builder Hub profile only makes sense once setup has been done. A missing plugin config, or one still holding `[PLACEHOLDER]` values, is treated as a sign that it has not, and the user is sent to `/legal-builder-hub:cold-start-interview`. This check follows the opening step of the `customize` skill in Anthropic's claude-for-legal repository, which instructs Claude to read `~/.claude/plugins/config/claude-for-legal/legal-builder-hub/CLAUDE.md` along with the shared `~/.claude/plugins/config/claude-for-legal/company-profile.md` in the directory above it.